The Quality Assessment Framework is the part of the `/explore-data` skill that guides how Claude judges a dataset's quality. The skill ships in the data analyst plugin of Anthropic's knowledge-work-plugins GitHub repository. Its framework has four areas: a completeness score that rates each column by non-null share, consistency checks for conflicting formats or values, accuracy indicators that act as red flags for wrong data, and a timeliness assessment covering updates, lag and gaps.